How do you know that a setup is ready once Google, and no longer Anthropic, manages your Claude service on Google Cloud? Send a test request first and your own code second. Earlier in the process, check access for both the project and the identity making calls, and compare the features you use with the unsupported list. Rate limits, which Google Cloud manages, deserve a review ahead of any production cutover. These checks belong to the migration from Claude Models on Google Cloud (Anthropic managed) to Claude Models on Google Cloud (Google managed).